**Q: Designing error handling for a content-tagging service on Claude Haiku 5.5. Besides HTTP failures, is there an outcome people forget to plan for?**

Plan for refusals. Claude Haiku 5.5 has safety classifiers, and when they decline a request the response can come back with `stop_reason: "refusal"`. The `stop_reason` field tells you why generation ended, so have your tagging code check it rather than assuming every response carries usable tags.

Claude Haiku 5.5 also has no server-side fallback, meaning the platform does not pass a refused request to another model for you. Whatever should happen next belongs in your application. For a tagging service, that might be marking the item as untagged, logging it, or placing it in a queue for a person to review.